**We audit Bash usage with `OTEL_LOG_TOOL_DETAILS=1` in Claude Code. I heard values get cut at 512 characters. Will long commands be clipped?**

The 512-character limit belongs to a different attribute than the one holding your commands. With the flag on, `tool_result` and `tool_decision` events include `tool_parameters`, which contains Bash commands, MCP server and tool names, and skill names. Fields there such as `full_command` are emitted untruncated. Separately, `tool_result` events also include `tool_input`, which holds file paths, URLs, search patterns and other arguments. In `tool_input`, individual values over 512 characters are truncated, and the total is bounded to about 4 K characters. Arguments may contain sensitive values, so filter or redact these attributes in your telemetry backend as needed.